**Checking on a Message Batch and reading its results**

Results of a Claude Message Batch are streamed as a `.jsonl` file by `GET /v1/messages/batches/{message_batch_id}/results`. To learn whether a batch has finished, a caller can poll the retrieve endpoint, which is idempotent. The response from that endpoint includes `results_url`, the field a caller makes a request to in order to reach the results. In the Claude Message Batches API, the retrieve endpoint is `GET /v1/messages/batches/{message_batch_id}`.